**Is the version header optional on the Claude API?**

*I've always skipped version headers on REST APIs and taken the default. With curl against Claude, the bearer token should be all I need, right?*

Not on the Claude API. A direct HTTP request that calls Claude requires two headers on top of the credential: `anthropic-version`, holding an API version such as `2026-10-21`, and `content-type`, set to `application/json`.

```http
Authorization: Bearer <token>
anthropic-version: 2026-10-21
content-type: application/json
```

If you've seen Claude code that never mentions them, it may have used one of Anthropic's client SDKs, which send the authentication, version and content-type headers for you. One header stays your job even with an SDK: `anthropic-workspace-id`, needed when a Developer API key is scoped to the organization.